So that a law student can recompute a deadline from the rule itself, each regularly seen deadline type gets its own row, with the governing rule cited under Notes. The range shown in the row is only a window of plausible dates and carries no weight as a holding. Local rules must be confirmed every time, because the court's own rule is not replaced by this check. This is the design of `plausibility-bands/CA.md` in Anthropic's legal-clinic plugin, Claude for Law School Clinics.